**My eval runner keeps all results in memory and dumps one file at the end. It's always worked for me. Is that fine for hill-climbing a Claude app?**

Change it to write as it goes. In the hill-climbing loop, where you rerun a fixed eval after each change to your Claude app, `results.jsonl` should be appended to the moment each case finishes. If the runner crashes midway, the completed cases are already on disk. A single write at the end would lose them, and an eval run can last from minutes to hours.

The format is one JSON object per line, with one line for every combination of case and rep (a repeated run of the same case). With `reps` set to 2, `case_17` produces two lines.